# Questions and Answers: Maintaining CLAUDE.md Over Time

`CLAUDE.md` is the markdown file through which a team briefs Claude Code on its project. These questions come up once a team has one.

**Is the draft from `/init` ready to use as it stands?**
Review it first. The `/init` command has Claude explore the codebase and write up build commands, test commands, a structure overview and detected conventions. Read that draft, strike whatever is inaccurate, and commit it. The job takes about five minutes.

**What should prompt a later update?**
The file is a living onboarding document rather than a specification, and three occasions call for a change:

- Claude gets the same thing wrong twice. That signals a missing rule, and one added line addresses it.
- A convention changes, such as a new framework, test runner or set of lint rules.
- A quarter has passed. Skim the file and delete what is stale, because outdated instructions are worse than none.

**What should the skim remove besides stale lines?**
Cut changelogs and history, anything the file tree already shows, and aspirational rules that the team does not follow in practice. Full API documentation can go too, since Claude is able to read the code directly.

**Is the pruning about saving money?**
Only in small part for Claude for Enterprise customers. Thanks to prompt caching, a sizeable `CLAUDE.md` costs full tokens once per Claude Code session and once more after any idle gap long enough for the cache to expire, rather than with every message. The Enterprise usage dashboard reports its footprint almost entirely as cache-read tokens instead of standard input tokens. The stronger reasons for a lean file are context-window space and signal-to-noise, so useful lines need not be dropped purely to control per-message spend.